As a conversation with Claude goes on, your view of what would help most can develop, and you can give Claude a new job within that chat. Your own aim, such as improving the quality of your work, stays fixed. A follow-up message redirects Claude: "Actually, your goal is to give me a list of five experiments I can try to use AI to improve the quality of my work, with a clear hypothesis for each." You then add what you want AI to help with and what you will keep. The technique appears in Claude Academy's AI Fluency for Scientists (beta).